**Mentioning a Claude Code subagent without the picker**

You can skip the typeahead picker in Claude Code and write a subagent mention by hand. File suggestions will appear instead of agents as you type it, which doesn't mean it failed, because the mention is resolved to the agent on submit. A plugin subagent needs its plugin-scoped name, giving something like `@agent-my-plugin:code-reviewer`, while a local subagent needs only its own name. The general pattern for local subagents is `@agent-<name>`.